**Modifying an existing Word file from Python**

Changing a Word document that already exists calls for a different tool than creating one. Common operations can go through high-level methods, harder cases can reach the underlying DOM directly, and infrastructure setup is taken care of automatically. All of this comes from a Python library for OOXML manipulation called the Document library, which Anthropic's docx skill, in the resume-generator demo of claude-agent-sdk-demos, names as Claude's tool for edits.